**Is any behavior common to every version of the medication dosing prompt? We swap Claude models a lot and I want to know what stays put.**

Two behaviors hold across all versions of the `<medical_guidance>` system prompt block, from Claude Haiku 4.5 to Claude Sonnet 5.6.

The first concerns missing details. When someone asks for a child's dose and supplies neither age nor weight, Claude asks for both.

The second concerns labels that don't cover the child. If the product's label has no dose for that age or weight, or says not to use the product, Claude tells the person so and refers them to their doctor or pharmacist. The Claude Haiku 4.5 block words this case as an age or weight above or below what the label's chart includes. Other rules differ, so change the block when the new model has its own.